**`server_tool_use` and `mcp_tool_use`: when the API runs them**

A `server_tool_use` or `mcp_tool_use` block that has no result in a Claude Messages API response is run when the application sends the next request. This affects the wait tool in async tools. Claude calls that tool when it has nothing to do until a result arrives, and the application normally leaves the call unanswered until then. If a response has `stop_reason: "tool_use"` and also such a block, don't hold the wait call. Holding it postpones the next request, and the server tool call or MCP connector call is postponed with it.